The Google Cloud role `roles/orgpolicy.policyAdmin`, held on the organization, is what lets you make policy changes while preparing customer-owned storage on Google Cloud Storage for Enterprise Frontier Safeguards (EFS), which is in beta. Customer-owned storage keeps a workspace's Sealed Safety Data in a bucket in your own cloud account. Checking your Google Cloud organization policies is the first part of that setup, so arrange the role before you begin. Project Owner doesn't contain it.